# Letter to a new administrator about Create Workspace responses

Welcome to the team. You'll be creating workspaces through the Admin API with our bucket already attached, so here is how to read what comes back.

We use customer-owned storage, a piece of Enterprise Frontier Safeguards (EFS) that keeps Sealed Safety Data in our own cloud account. EFS is in beta. A Create Workspace request accepts the same `inference_data_privacy` settings as an attach request. The name is `InferenceDataPrivacy` in Go and C#, and `inferenceDataPrivacy` in Java and PHP. A workspace made this way is on EFS even if its organization has Legacy Zero Data Retention (ZDR), though the attach doesn't take effect immediately.

When a request fails, first work out whether a workspace now exists. With `workspace_created_incomplete` it does, so never resend that request.

With `authorization_check_unavailable` it doesn't, and resending is correct once you have waited the number of seconds in the `Retry-After` header. Keep this apart from `storage_not_ready`, a 503 error that Messages API requests on Claude Platform can return while a storage change is taking effect. For that one, you try again in a minute.

Two other codes also leave you without a workspace, and each needs a person to act. `grant_required` reflects the fact that an approval Anthropic gave for specific workspaces doesn't cover a new one. Under Legacy ZDR, contact the Anthropic account team. Otherwise there are three steps, in order: create the workspace with no bucket, ask the account team to have it approved, then attach the bucket. `baa_confirmation_required` applies to organizations with a Business Associate Agreement, on attach requests as well as creation. Someone resolves it by turning on EFS in the Claude Console and selecting the checkbox about protected health information.